**"Verified", "Pending" and "Refresh" in Claude domain verification**

The green "Verified" badge marks a successful domain verification for Claude single sign-on (SSO), and the instructions page can be closed once it appears. After adding the TXT record, wait 10 minutes for the DNS change to propagate, keeping in mind that DNS changes can take 24-48 hours to propagate globally. When the domain shows "Pending," the "Refresh" button re-checks DNS. It will not show Verified until the published TXT record exactly matches the expected value.